**I'm new to Zoom OAuth. Why do I see two nearly identical scope names next to each Zoom Events endpoint?**

Each scope is listed in two forms. A granular scope is a string that Zoom's OAuth system ties to specific API endpoints, and the granular scopes reference in the Zoom plugin for Claude (anthropics/knowledge-work-plugins) gives a base scope plus a variant ending in `:admin` for the Zoom Events Attendee Actions, Co Editors, Emails, Event Access, Events and Exhibitors endpoints. Getting an event, for example, shows this pair:

```
zoom_events:read:event
zoom_events:read:event:admin
```

Creating an exhibitor follows the same arrangement, with `zoom_events:write:exhibitor` and `zoom_events:write:exhibitor:admin`.